Anthropic has to decide which Kubernetes tokens map to which Anthropic service account in Claude API Workload Identity Federation (WIF). It looks at the token's `sub` claim and audience:

```json
"match": {
  "subject_prefix": "system:serviceaccount:inference:inference-worker",
  "audience": "https://api.anthropic.com"
},
"target": {
  "type": "service_account",
  "service_account_id": "svac_..."
}
```

Alongside these go `"name": "onprem-inference"`, `"issuer_id": "fdis_..."`, `"workspace_id": "wrkspc_..."`, `"oauth_scope": "workspace:developer"` and `"token_lifetime_seconds": 3600` in this example. The object holding all of these fields is the federation rule.